Settings > Billing is where a Claude Pro, Max, or Ultra plan is cancelled if it was bought on the web version of Claude (claude.ai) or in Claude Desktop for Mac, Windows, or Linux. Log in on a web browser or open the desktop app. Click your initials or name in the lower left corner, select "Settings" from the menu, go to Billing, and click the "Cancel" button. Doing so at least 24 hours before the next billing date avoids a charge for the next period.